**Q: Is `xhigh` effort on Claude Fable 5.2 worth turning on for all our coding agents?**

Not across the board. Reserve `xhigh` for your hardest long-running coding and agentic work, and only where you have measured an improvement. On Anthropic's internal coding evaluations, Claude Fable 5.2 scored just slightly better at `xhigh` while using many more tokens.

Effort sets how much the model thinks and how many tool calls, tokens, and time a turn takes, so raising it everywhere means paying more on every task. Run your toughest cases at `high`, the Claude API default, and again at `xhigh`. Switch only the workloads where the higher level shows a gain.